Before depending on a skill built for a recurring process, validate it with evals. For any delegated task, look over both the plan Claude proposes and the output it hands back. These checks keep multi-step work safe to share with a team, and they are the safe-working habits recommended for Claude Cowork.